If long thinking by Claude times out behind LiteLLM's `/chat/completions` or another OpenAI-format route, the gateway is dropping the textless events that the Claude API uses to keep the stream open. The client side can fix it by waiting longer or by switching to LiteLLM's `/v1/messages` route. Alternatively, the operator of a LiteLLM proxy can edit its configuration file and, under `litellm_settings`, set `sse_keepalive_ping_interval_seconds` to `15`. Only one of these changes is needed.